**What survives when a foreground subagent is cut off**

Partial work isn't always lost when a rate limit, overload, or server error interrupts a Claude Code subagent running in the foreground, meaning the main conversation is waiting on it. If the subagent had already produced text, Claude receives that text from the Agent tool, along with a note saying the run was cut off and the task is unfinished. Tool calls alone don't count as text output. With only tool calls, or with no output at all, the run fails, and Claude gets the error detail preceded by `Agent terminated early due to an API error`.